Frequent proposals to rewrite governance can cause churn, yet the Model Context Protocol (MCP) project still needs a way to make necessary changes. Its answer was to reserve amendment proposals for Lead Maintainers, the people most deeply invested in the project, and to make each amendment depend on two-thirds approval from the Core Maintainers. That threshold means a change passes only when those who actively govern the project broadly back it. Both choices, and the reasons for them, are recorded in SEP-2085, dated 2025-12-05.